The handler for a stock photo marketplace's Claude login looks for an error parameter before anything else, so it reacts to a request without knowing whether the site ever started that sign-in.

Sign in with Claude, a Beta Service whose behavior can change, sets an order for checking the callback, the redirect that returns the browser to the app:

1. `state` must match the value stored in this browser's own session when the sign-in began.
2. `iss`, the issuer, must be exactly `https://identity.anthropic.com/users` after URL decoding. It is not `auth.claude.com`, although the redirect comes from there.
3. `error`, if present, means that the app stops and tells the user that the sign-in didn't complete.

When `state` or `iss` is missing or wrong, the back end stops and redirects to an error page. The redirect matters because it keeps the one-time code from staying in the address bar.